"Why did this exception stop counting?" is the tooltip text that a podcast network's admin panel must answer for each lapsed sign-off. In the Security posture results of Claude Platform's Compliance API, the answer is the `state` of the control's `attestation`. Three values mean the attestation no longer has effect:

| `state` | Reason |
| --- | --- |
| `check_passing` | The check passes, so there is no risk to accept. |
| `setting_changed` | The check fails on a value other than the one whose risk was accepted, or the accepted risk was already recorded as ended. |
| `review_due` | The end date has come. |

Only one reason is returned. When several apply, the response gives the first of `check_passing`, `setting_changed` and `review_due`. An accepted risk whose end date has come and whose check now fails on a different value reports `setting_changed`, so the tooltip should not claim that the date is still ahead.